**My calls to Claude Sonnet 4.6 with `budget_tokens` run fine. Is there any reason to touch them?**

Yes, plan a migration. The setup you describe is extended thinking, where a Claude API request sets `thinking.type` to `"enabled"` and gives a fixed `budget_tokens` value. Claude Opus 4.6 and Claude Sonnet 4.6 both still accept it, which is why nothing has broken, but the mode is deprecated on those two models.

The replacement is adaptive thinking. You drop the budget, set `thinking.type` to `"adaptive"`, and control depth through `output_config.effort`. Making the change on 4.6 also prepares the code for later upgrades, since Claude 4.7 and later models answer `"enabled"` with a 400 error.